# Who writes the summary decides whether kept thinking survives

Claude models with preserved thinking, such as Claude Fable 5.1, run a prefix check: when a request sends an earlier thinking block back, the model checks it against the conversation that produced it. Shortening a conversation changes what comes before the turns you keep, so the method of shortening matters.

A summary written by your own code takes the place of the messages that later thinking came after. The thinking in any turn kept after that summary therefore fails the prefix check. A summary produced by the Claude API through compaction (beta, header `compact-2026-09-04`) is treated differently: the check accepts that swap, so kept thinking can remain valid. If you need the thinking, have the API write the summary.

The rule is not tied to on-demand compaction. It holds anywhere the prefix check runs, including applications that never send a compaction request and manage history entirely on the client.

Three other kinds of kept turn fail the same way:

- turns kept by pausing after compaction at a token threshold
- turns Claude produced while your code was writing a summary in the background
- turns left after a cut of the history

One client-side pattern avoids the problem. Send a single user message that holds only your summary and the next instruction. Such a request carries no earlier thinking, so nothing from the old conversation is checked, and the thinking Claude produces from then on is valid.